Setup of workload authorization grants on the server side falls to the operator of the self-hosted Claude Managed Agents server. Grants are the beta feature that gets each agent an OAuth access token, and the steps are done once for each MCP server. Step one happens elsewhere: the owner of the authorization server and the owner of the MCP server configure their own servers to accept workload authorization grants.